**Health Connect and Android work profiles in Claude for Android**

Health Connect, the Android platform through which Claude for Android reads health and fitness data, isn't supported when using work profiles on Android devices. A work profile can therefore be the reason health data doesn't appear in Claude. The health integration itself is in beta and requires a Pro, Max, or Ultra plan, a US location, and Android 14 or later.